An operations engineer supervises unattended agent processes that connect to a remote endpoint. When the connection was rejected for good, a process would end with a success code, so her monitoring never raised an alert. She resorted to checking by hand whether work had really happened.

Version 0.3.142 of the Claude Agent SDK for TypeScript addressed this for headless sessions started with `--sdk-url`. From that release, such a session exits non-zero and writes a diagnostic to stderr when the remote transport closes permanently. Before it, the session silently exited 0. The cases that count as a permanent close are a 401, 403 or 404, or a permanent WebSocket close.

On 0.3.142 or later, her supervisor can treat a non-zero exit code as a failure and capture stderr to see the diagnostic.